**I have a pile of saved kitchen photos but no idea what the look is called. Can Claude tell from pictures?**

Yes. Claude can analyze your saved design inspiration images together and identify the style that runs across them, pinning down the specific aesthetic. Having a name and definition for the look helps in two practical ways: you can find pieces that match, and you can communicate your vision to contractors. After the style is identified, Claude can search across price ranges and show you where to save and where spending more is worth the investment. In Claude Academy's kitchen example, Claude identified the saved images as Modern Organic, described as clean minimalism with warm natural materials.